Widening the reach of a Claude Tag Bundle credential, so that it applies to requests it previously did not match, cannot be done without sending the secret again. The same holds for any change to a setting inside the credential's `auth` object, which defines how it authenticates to the outside service. In both situations the secret must be part of the request to the Claude API's beta Update Bundle Credential endpoint, `POST /v1/organizations/claude_tag/bundles/{bundle_id}/credentials/{credential_id}`.